**I run ecommerce operations and already have plenty of reporting. Am I right that the Noibu plugin for Claude is meant to help me act on problems and automate work, rather than just analyze data?**

Yes, that matches how the plugin is presented. The Noibu plugin's listing in the Claude plugin marketplace tells users to "Go beyond analysis" and names three things they can do with it. First, they can surface what is costing them revenue. Second, they can take action across their stack. Third, they can build workflows to automate work end-to-end. These are the listing's claims about the plugin, which is built for ecommerce. It connects Claude to a store's session, error, and conversion data through Noibu, and also to marketing, support, and commerce platforms.